Picking a model for a visually built agent means choosing among five families. Fable offers `claude-fable-5-2`, `claude-fable-5-1` and `claude-fable-5`. Mythos has `claude-mythos-5-2`, `claude-mythos-5-1`, `claude-mythos-5` and `claude-mythos-preview`. From Opus come `claude-opus-5-6`, `claude-opus-5-5`, `claude-opus-5`, `claude-opus-4-8`, `claude-opus-4-7`, `claude-opus-4-6` and `claude-opus-4-5-20251101`. Sonnet covers `claude-sonnet-5-6`, `claude-sonnet-5-5`, `claude-sonnet-5` and `claude-sonnet-4-6`, and Haiku covers `claude-haiku-5-5` and `claude-haiku-4-5-20251001`. All of these are supported, in beta, by the Claude Console agent builder for Claude Managed Agents.